When you work out which SPIFFE ID a Claude federation rule should match for Idira Secure Workload Access (SWA), use the pod's namespace and Kubernetes service account if you run on Kubernetes. More generally, in the file-based Claude API setup, take the values from the location of the process that fetches the identity token from the SWA Agent. SWA identifies that process itself, and it is spiffe-helper.